Tracking IDs, the identifiers that the Zoom Meeting SDK for Web uses to recognize users across sessions, have four use cases in the Meeting SDK Web reference of the partner-built Zoom plugin (Anthropic's knowledge-work-plugins repository). They are analytics and reporting, user identification across meetings, integration with the developer's own user database, and conversion tracking.